**What comes back after storing a secret in a bundle**

A system that stores an API key or password in a Claude Tag bundle will not find that secret in the reply, which never contains it. What the system does receive is an identifier, and any later change to the credential depends on having it. That identifier is the credential's `id`, returned by `POST /v1/organizations/claude_tag/bundles/$BUNDLE_ID/credentials` in the Claude Tag API, a beta for organizations on a Claude Enterprise plan.